`iter.Next()`, `iter.Current()` and `iter.Err()` are the three methods that consume the iterator returned by `client.Beta.Agents.Versions.ListAutoPaging`, the Anthropic Go SDK call (beta namespace) that lists the versions of a Claude Managed Agents agent. `Next()` serves as the condition of the `for` loop. `Current()`, called inside the loop body, hands back one agent version. `Err()` belongs after the loop has ended, where it catches any failure.

```go
iter := client.Beta.Agents.Versions.ListAutoPaging(ctx, agent.ID, anthropic.BetaAgentVersionListParams{})
for iter.Next() {
    version := iter.Current()
    fmt.Printf("Version %d\n", version.Version)
}
if err := iter.Err(); err != nil {
    panic(err)
}
```